Keeping an Anthropic API key secure starts with keeping it out of version control. For the Rust MCP (Model Context Protocol) client built in the 2026-07-28 tutorial, the ignore rule is appended with this command:

```bash
echo ".env" >> .gitignore
```

The ignored file is where the key lives. After getting a key from the Claude Console, the developer saves it in `.env` under the variable name `ANTHROPIC_API_KEY`, putting the real key in place of the placeholder:

```bash
echo "ANTHROPIC_API_KEY=your-api-key-goes-here" > .env
```